**Q: For a multi-statement script sent through `javascript_exec`, do I hand Claude the console output or something else?**

Return the value of the last expression, as text. `javascript_exec`, a member of Claude's browser use tool (`browser_toolset_20260801`), runs its `text` input as JavaScript in the page context. Take this input:

```json
{ "text": "const n = 2; n * 21" }
```

The final expression evaluates to 42, so your application replies with a `text` block containing `42`. Console lines have their own member, `read_console`.

`javascript_exec` is off by default and should remain disabled unless your task needs it. While it's disabled, it's absent from the definition Claude receives, yet a call naming it isn't ruled out. Answer any such call with an error result.